# Worked Example: Testing the Claude Code `diff` Mod Outside Git

`diff` is a built-in Claude Code mod, a plugin whose behaviour lives in a hooks module. Its `/diff` command displays the session's uncommitted changes, file by file with their hunks, in a pane beside the transcript that refreshes as Claude edits files and runs commands. This test checks what happens with no git repository.

```ts
import { describe, expect, mock, test, tier } from 'claude-code/testing'

tier('builtin')

describe('register', () => {
  test('outside a git repository /diff says so, opens nothing', async ($, on) => {
    const opened: string[] = []
    mock.clock(on)
    on('session.start', ($, e) => ({ cwd: e.cwd }))
    on('command.register', ($, e) => ({ value: { command: e.name } }))
    on('process.run', () => ({
      value: {
        exitCode: 128,
        stdout: '',
        stderr: 'fatal: not a git repository',
        isStdoutTruncated: false,
        isStderrTruncated: false,
      },
    }))
    on('ui.open', ($, e, next) => {
      opened.push(e.id)
      return next(e)
    })

    await $.session.start({ surface: 'terminal', isInteractive: true, cwd: '/work' })
    const { text } = await $.command.run({
      command: 'diff',
      args: '',
      origin: { kind: 'composer' },
      presentation: { isFullscreen: true, columns: 160 },
    })

    expect(text).toContain("isn't in a git repository")
    expect(opened).toEqual([])
  })
})
```

The single `describe` carries the name of what the file covers, as `register.test.ts` covers `hooks/register.ts` and `git.test.ts` covers `hooks/git/`. Such files live in the mod's `tests/` folder, shared pieces go under `tests/fixtures/` with one export each, and `claude plugin test mods/diff` runs them.

Here `$` is the engine's own, so each call travels through all of the mod's hooks as shipped. The `on` hooks stand in for the rest of the world beneath the mod. Nothing is below them, and a call they leave unanswered throws with its event named; `ui.render` answers, with the node Claude Code draws.

Two techniques extend the pattern. To see what a dispatch does before it answers, start it unawaited, `await clock.settle()`, then look; the clock does not move. To press a `Button` the test rendered, call `$.ui.press({ plugin, key })`, which acts as a click in the terminal does.